**`ANTHROPIC_API_KEY` in "Tool search with embeddings"**

`ANTHROPIC_API_KEY` is the variable that holds the API key in the Claude Cookbook recipe "Tool search with embeddings". It is stored in a `.env` file:

```
ANTHROPIC_API_KEY=your_key_here
```

The Python code calls `load_dotenv()` from python-dotenv to load that file into the environment, then creates the client:

```python
import anthropic
from dotenv import load_dotenv

load_dotenv()
claude_client = anthropic.Anthropic()
```

`anthropic.Anthropic()` is called with no arguments because it reads the API key from the environment.